**408, 409, 429 and 5xx: retried statuses (Anthropic Python SDK)**

408 Request Timeout, 409 Conflict, 429 Too Many Requests and the 5xx server errors are the HTTP statuses that the Anthropic Python SDK retries by default. Two further kinds of failure are retried too: connection errors and timeouts. The status list has an exception. Whenever a response carries an `x-should-retry` header, whose value is `true` or `false`, the SDK follows that header instead of the status.